**`container_upload` blocks and other attachments in a compacted history**

A `container_upload` block does not survive on-demand compaction, the Claude API beta feature (header `compact-2026-09-04`) in which an application sends the `compaction` parameter and receives a summary block. The same holds for images, documents and fetched URLs. All four are gone once the `compaction` block replaces the messages that held them, because the summary can't carry that content. The application has to upload the material again, or restate it, if a later turn still needs it.